"Join/start behavior not matching expectations" is the second entry in the Zoom plugin's "Unreal Common Issues" guide, part of Anthropic's knowledge-work-plugins repository. It applies when joining or starting a meeting through the Zoom Meeting SDK for Unreal does not work the way the developer expected. The entry says to compare the wrapper docs with the semantics of the base SDK. It also says to verify token/signature validity and role alignment.